**How do I launch a Claude compaction request in Python without blocking?**

*Is there a special async flag in the API, or do I handle it myself?*

For background compaction (beta), you use Python's own concurrency tools. Record the message count, submit the request on a copy of the history, and go straight on to the next turn. Here `history` is your message list and `SYSTEM` your system prompt:

```python
from concurrent.futures import ThreadPoolExecutor

import anthropic

client = anthropic.Anthropic()
executor = ThreadPoolExecutor(max_workers=1)

sent = len(history)
pending = executor.submit(
    client.beta.messages.create,
    model="claude-opus-5-6",
    max_tokens=16000,
    system=SYSTEM,
    betas=["compact-2026-09-04"],
    messages=history.copy(),
    compaction={"type": "summarize"},
)
```

`compaction={"type": "summarize"}` asks Claude Opus 5.6 for the summary, and `pending` is the future you check later. `sent` marks how many messages to replace.